**Claude Desktop versions that accept earlier Claude Code releases**

Claude Desktop on 3P 20.3155.0 to 20.12914.0 accept Claude Code up to 13 patch releases earlier than the version they pass, where a corporate launcher on an SSH host runs its own copy. They pass 2.1.358, so their range is 2.1.345 to 2.1.388. A later Claude Desktop version can go back to 10. Versions from 19.28495.1 and before 20.3155.0 accept up to 10 patch releases earlier, but none before 2.1.341. One that passes 2.1.355 accepts 2.1.345 to 2.1.385. Some setups, such as a device configured from the Enterprise Admin Console, accept only the passed version.